Seating charts that agents drew for a wedding-planning service are still in the working folders of completed sessions. The operator is about to add an outbound proxy on Kubernetes and assumes that only running sessions are affected.

Finished sessions lose their files too. Turning on the egress gateway (`cma-egress`) for self-hosted Claude Managed Agents means deleting every earlier sandbox, because those can't start their workers after the change. This permanently erases the `/workspace` files of all sessions in the environment, so copy the charts out first. An environment that has run no sessions skips the step.

```bash
kubectl -n cma scale deployment cma-dispatcher --replicas=0
kubectl -n cma delete sandboxwarmpools --all
kubectl -n cma delete sandboxclaims --all
kubectl -n cma delete sandboxes --all   # GKE only
```

Rerun `kubectl -n cma get sandboxes,pods,pvc` until nothing is found. The later `helm upgrade` for the sandboxes' side restarts the dispatcher.